**Q: I'm new to this. When I ask the Email Agent Demo for an email automation, what is Claude supposed to work out before it writes any code?**

The listener-creator skill in Anthropic's Email Agent Demo tells Claude to begin by parsing your request for four things:

1. **Event type**: what triggers the listener, such as `email_received` or `scheduled_time`.
2. **Filter conditions**: which emails or events match, by sender, subject keywords or time.
3. **Actions**: what should happen, such as notify, archive, star, mark as read or add label.
4. **Priority**: how urgent it is, which is high, normal or low.

A listener is a TypeScript file that reacts to email events. Once the intent is understood, the skill's next steps are choosing the event type and writing that file.